**Q: Code review: my teammate's extractor grabs everything between the outermost braces of a Claude Sonnet 5.5 reply. What should it do instead?**

Scan for values and keep the last one. When JSON is requested in the prompt, Claude Sonnet 5.5 occasionally writes a draft before its final JSON, and a first-`{`-to-last-`}` slice captures both.

Read only the `text` blocks, and treat `stop_reason` `"max_tokens"` as failed. Try a parse at each `{` or `[`. After a success, resume at the end of that value so nested values aren't counted separately. In Python:

```python
import json

def final_json(text):
    decoder = json.JSONDecoder()
    pos, last = 0, None
    while pos < len(text):
        if text[pos] in "{[":
            try:
                last, pos = decoder.raw_decode(text, pos)
                continue
            except json.JSONDecodeError:
                pass
        pos += 1
    return last
```